**Troubleshooting file access on an MCP server that uses roots**

Roots are how the Model Context Protocol (MCP) grants a server access to specific files and folders on a user's local machine. Two opposite symptoms can appear around them.

**Symptom: Claude says a file isn't accessible from the current server configuration.**

This is the expected result when the server enforces roots and the file lies outside them. Claude's attempt to reach the file produces an error, and Claude can pass that news to the user. Compare the file's location with the approved roots. With Desktop as the only granted folder, for instance, files in Documents or Downloads are out of bounds.

**Symptom: a tool reads files outside the approved roots with no error.**

Here the boundary was granted but never enforced. The MCP SDK does not apply root restrictions automatically, so a Desktop-only grant holds only if the developer has implemented the check. Look for two things in the server code.

First, confirm that a root-checking helper exists. A typical one is named `is_path_allowed()` and returns true or false depending on whether a path falls within an approved root.

Second, confirm that every tool touching files or directories calls the helper, and that the call comes before the file operation. In pseudocode:

```
is_path_allowed(path):
    get the list of approved roots
    return whether path falls within one of them

any tool that accesses files or directories:
    if not is_path_allowed(path): return an error
    perform the file operation
```

A tool that omits the call leaves its file operations unchecked.